**Finding where a memory store lives in a Managed Agents sandbox**

Code that needs the directory of an attached memory store (the beta feature for cross-session documents in Claude Managed Agents) might be tempted to rebuild it by slugging the display name and placing it under `/mnt/memory/`. The recommended approach is to skip that manual step, since the platform returns the exact location. Look at the session's memory-store resource and use the value of `mount_path`. This concerns sandbox mounts, which Amazon Bedrock replaces with memory tools that the service runs.